Ingrid manages her team's Claude Code permission rules, which govern tool use. A teammate wrote `Bash(*)` where she would have written plain `Bash`, and she wonders whether to correct it. She also wants to know when agents that run in the background ask for approval to use tools.

Claude Code 2.1.20, released January 27, 2026, answered both questions. It changed permission rules like `Bash(*)` to be accepted and treated as equivalent to `Bash`, so these two forms mean the same thing:

```
Bash(*)
Bash
```

The same release changed background agents to prompt for tool permissions before launching, so the approval step came up front. On 2.1.20 or later, Ingrid can leave her teammate's rule as written, remembering that it is as broad as `Bash` itself.